An online bike shop wants its support agent to give refunds, but only after a supervisor agrees. Asking the supervisor is an async tool on the Claude Messages API: the call gets a `tool_result` with `status: "running"`, and the decision is sent later. Claude keeps working in the meantime and could try the refund early.

A safe design gives the `issue_refund` tool a single input, the refund's ID. The function behind the tool looks up the approval of that refund in the shop's own records, which are filled from the supervisor's action. If no approval exists, it issues nothing and returns a `tool_result` with `status: "failed"`. That block must not also carry `is_error`, because a block can't have both `status` and `is_error`. Since the tool accepts only an ID, no text in the conversation can stand in for the approval.